**Q: Doesn't "Auto" in Claude Cowork mean Claude will never stop to ask me anything? I've been avoiding it for that reason.**

No, that describes a different mode. **Auto** is the picker label for **Automatically approve**, one of Cowork's three approval modes. With it selected, Claude runs on its own but still pauses to ask you if anything looks unsafe. The mode that never pauses, even for unsafe actions, is Skip all approvals, labeled Skip.

Keep in mind that Automatically approve also applies to your connectors, and you can set tool permissions to choose what Claude may use in each one. On Team and Enterprise plans, Automatically approve appears unless it's off for your organization, and it is grayed out if the selected model can't use it.